**Q: We built up an internal library of plugins and skills, but half the team forgets it exists. Does Claude Desktop do anything to surface them? We're on a third-party deployment.**

It does, in chat. On 2026-08-25, Claude Desktop v1.37937.0 added suggestions for plugins and skills on third-party (3P) deployments, and those suggestions draw on your organization's own library. That puts your team's internal plugins and skills in front of members while they are chatting. The feature came with v1.37937.0, so teammates whose app is on an earlier version should update to see the suggestions.